**Q: Clicking "I agree" on a software installer is trivial. Why not let Claude do it unattended?**

Agreeing to terms of service is a task that requires affirmative consent, meaning that someone has to actively say yes, and the suggested precaution for Claude's computer use tool is to have a human confirm it. Accepting cookies and completing financial transactions fall in the same category. The rule extends to any decision that might have meaningful real-world consequences, however small the click looks. Since your application executes every computer use call in its own environment, you can place the confirmation step there and get a person's approval before the action is carried out.